The abbreviation TTFT (time to first token) is ambiguous in discussions of Claude API latency. In Anthropic's latency terminology it refers to the first token of any kind, thinking included. Many people apply it to the first output after thinking instead, a point for which Anthropic's term is time to first visible output. To find out which meaning a given application uses, check its code or logs and see which event the timer actually records.